**Q: What does Claude Cowork actually do? Is it just another chat window?**

Claude Cowork is a version of Claude that acts on your behalf. It has three abilities that set it apart from a plain chat tool. It can read and write files on your computer. It can use the work apps you have connected to it. And it can run multi-step tasks for you, meaning jobs that take several actions in sequence rather than a single reply. Anthropic presents it as a tool for getting the work itself done, in contrast to a chat window, where you receive an answer and then have to turn it into a finished piece of work yourself.